Once a model is retired, a cron-driven agent that still depends on it cannot start its next scheduled session. In Claude Managed Agents (beta), the dependency may sit in the scheduled deployment's agent version, in its advisor, or in an agent that it lists. On Claude Platform on AWS, each trigger writes a `session_creation_rejected_error` run while the deployment stays active, and this continues until the agent is updated and the deployment moves to its latest version. Outside that platform, the trigger pauses the deployment and the failed run reports `unknown_error` as its `error.type`.